**Finding the Right Sprites Tool: Machine, Execution or Service**

A Sprite, as the Sprites listing in the Claude marketplace defines it, is a persistent Linux computer that serves as a hardware-isolated execution environment for arbitrary code. The Sprites plugin gives Claude tools through an MCP server, and several of those tools have similar verbs but different targets. Identifying the target narrows the choice.

**Is the target the sprite itself?** Three lifecycle tools apply. `create_sprite` is named for making a sprite, `destroy_sprite` for removing one, and `list_sprites` for listing them. The last name is plural, while the other two are singular.

**Is the target an execution?** The execution group also has three members: `exec`, `exec_list` and `exec_kill`.

**Is the target a service?** This group is twice as large, with six tools. They are `service_create`, `service_start`, `service_stop`, `service_get`, `service_list` and `service_logs`. Creating and starting a service are separate tools, and logs have a tool of their own.

Two tasks show why the target matters. A request to list something could point to `list_sprites`, `exec_list` or `service_list`, depending on whether the subject is sprites, executions or services. A request to end something splits the same way, and each group uses a different verb: `destroy_sprite` for a sprite, `exec_kill` for an execution and `service_stop` for a service.